Two Claude Code slash commands draw on local data that manual cleanup can erase. Earlier `/insights` reports, and the cached analysis data behind them, are lost when you remove the `~/.claude/usage-data/` directory. The historical totals displayed by `/usage` come from a single file instead, and they are lost when you remove `~/.claude/stats-cache.json`.